**`ThreadCreateParams.builder()` in the Java SDK**

`ThreadCreateParams.builder()` starts the builder for a message thread helper's settings in Anthropic's Java SDK (3.2.0 or later). The built parameters are passed to `client.beta().messages().thread(...)`, and the resulting helper sends a turn when `send` is called, for example with a string. A message thread, in beta on the Claude Messages API, is a conversation kept on the server for a short time so that follow-up requests include only what is new.

```java
var thread = client.beta().messages().thread(ThreadCreateParams.builder()...build());
thread.send("...");
```